Real-estate agents watch Claude write property listings live in a small agency tool. The Rust developer has been estimating the length of each listing by counting words and would rather log the actual number of tokens generated.

That number is in the complete message. In the Claude API Rust SDK, `stream.final_message().await?` returns the complete message for a stream that was created with `accumulate()`, and the message includes usage:

```rust
let mut stream = client.messages().create_stream(params).accumulate().await?;
while let Some(event) = stream.try_next().await? {
    if let Some(text) = event.text_delta() {
        print!("{text}");
    }
}
let message = stream.final_message().await?;
println!("\n{} output tokens", message.usage.output_tokens);
```

Here `message.usage.output_tokens` replaces the word-count estimate. The `accumulate()` call has to come before `.await` when the stream is created, since that is what makes the stream build the final message.